**Q: I'm new to the Claude Code Migration Kit. Am I right that when the post-parity stage begins, the ported code is still supposed to contain the original bugs?**

Yes. The post-parity burndown prompt in Anthropic's Claude Code Migration Kit, `prompts/06-post-parity.md`, starts from exactly that premise. In its words, "The port shipped bug-for-bug; the markers are everything it deferred." The markers it means are the three kinds left in the code: `BUG(port)`, `TODO(port)` and `PERF(port)`. Because the prompt treats them as the full record of what the port put off, they make up the work list for the burndown. Claude is told to collect all of them from the target tree and decide what happens to each one.